A Java backend for a hotel concierge chat contains a hand-written `while` loop: send a request, check whether Claude wants a function, run it, append the result, repeat. The Anthropic Java SDK offers a beta tool runner that performs this cycle and tracks conversation state.

It is created through `client.beta().messages().toolRunner(...)`. The parameters class is the beta one, `com.anthropic.models.beta.messages.MessageCreateParams`, and each tool is attached with `addTool`. Below, `getWeather` and `calculateSum` are `BetaRunnableTool` objects defined earlier, and the model is Claude Opus 5.6.

```java
AnthropicClient client = AnthropicOkHttpClient.fromEnv();

BetaToolRunner runner = client.beta()
    .messages()
    .toolRunner(MessageCreateParams.builder()
        .model(Model.CLAUDE_OPUS_5_6)
        .maxTokens(1024)
        .addUserMessage("What's the weather like in Paris? Also, what's 15 + 27?")
        .addTool(getWeather)
        .addTool(calculateSum)
        .build());

for (BetaMessage message : runner) {
    IO.println(message);
}
```

A plain `for` loop over the runner yields each `BetaMessage` from Claude, while tool execution happens between iterations.